Priya builds container images for a logistics company. Her service lives in `/app`, and she starts Claude Code there. She wrote her build commands and naming conventions into `/CLAUDE.md` at the very top of the filesystem, yet Claude behaves as though it never saw them.

The placement is the problem. A CLAUDE.md file is a markdown file of persistent instructions that Claude Code reads when a session starts. At launch, Claude Code picks up `CLAUDE.md` and `CLAUDE.local.md` (the file for private, per-project preferences) from the current working directory and from each directory above it. The one parent it does not check is the filesystem root, `/`.

Priya fixes this by moving the file to `/app/CLAUDE.md`. Because `/app` is where she launches Claude Code, her instructions now load at the start of every session.